# Code review: a Claude Code user settings file that relaxes the sandbox

A teammate asked for feedback on this `~/.claude/settings.json`:

```json
{
  "sandbox": {
    "enabled": true,
    "filesystem": {
      "disabled": true
    },
    "network": {
      "allowedDomains": ["github.com", "*.npmjs.org"]
    },
    "ignoreViolations": {
      "*": ["/etc/hosts"]
    }
  }
}
```

**On the `filesystem` and `network` blocks.** These do what was intended: filesystem isolation is skipped, network isolation stays, and GitHub and npm are pre-allowed. Keep them only if the workload is trusted. Sandboxed commands gain the ability to write anywhere you can, including executables on `$PATH`, shell startup files, and this very settings file, so they can widen their own access. The `allowManagedDomainsOnly` setting would not close that gap.

**On whether `disabled` takes effect.** The location is valid, since `sandbox.filesystem.disabled` has user or managed scope. Check the organization's managed settings, though. Claude Code ignores your `true`, here or through `--settings`, when managed settings set the key to `false`, set another `sandbox.filesystem` key, include a `sandbox.credentials.files` entry with `"mode": "deny"`, or set `sandbox.credentials.preset` to `"standard"`. Valid `mask` entries, `envVars` entries, and `Read` or `Edit` deny rules don't lock it.

**On `ignoreViolations`.** The shape is correct: a command substring maps to an array of violation substrings, which are usually paths. Because `*` matches every command, a substring of the one command that probes `/etc/hosts` would be narrower. The setting grants no access and only suppresses reports of denials. It is accepted in any settings file, with limits on project and local settings, and leaving it unset means every violation is reported.